Helen sells office fit-outs. Her pitches land best when a company has just raised money or started hiring quickly, and too often she hears the news months late.

The Lusha plugin for Claude offers buying signals, which are events suggesting that a contact or company may be ready for a conversation. They include funding rounds, hiring surges, headcount changes, job changes and leadership moves. Lusha's Claude marketplace listing counts 26 dated buying signal types.

Every signal carries a date, which Lusha says is there so that users reach out at the right moment. Helen can tell a funding round from this quarter apart from an older one and order her calls accordingly. She asks Claude in ordinary language. Lusha's sample prompt ends with this kind of question: "tell me who raised funding this quarter."